Three candidates sit on a whiteboard at a ferry operator that wants Claude to call its sailing-schedule tools: the subordinate signer from the corporate hierarchy, the commercial authority behind the public website, and the self-signed root that already serves the onboard Wi-Fi.

None of them suits an MCP tunnel in Claude Enterprise. The tunnel's certificate authority (CA) must be a private, self-signed root, and its use must be dedicated to the tunnel. The subordinate signer is an intermediate CA and the commercial authority is a publicly trusted root, and both kinds miss the type requirement. The Wi-Fi root has the right type but serves another purpose, so it isn't dedicated.

The team needs a fourth option: a new private root that signs itself and is used for the tunnel alone. ECDSA P-384 is the key to use for a new CA.